A live preview pane in Fatima's writing app redraws the whole draft each time more text arrives. To do that she keeps running strings of her own, one for text and another for streamed JSON.

The Anthropic Python SDK tracks both. A `MessageStream` from `client.messages.stream()` yields a `text` event whenever the API returns a text `content_block_delta` event, and an `input_json` event whenever it returns a JSON one. Each event carries the delta, which is the new piece, along with a snapshot of everything accumulated so far.

```python
async for event in stream:
    if event.type == "text":
        event.text  # " there"
        event.snapshot  # "Hello, there"
    elif event.type == "input_json":
        event.partial_json  # ' there"'
        event.snapshot  # '{"message": "Hello, there"'
```

Fatima can draw `event.snapshot` directly. As the last line shows, a JSON snapshot can still be unfinished partway through.